A consultant named Tomás has inherited a client's warehouse app, built with the SAP Mobile Development Kit (MDK). Over the coming months he expects to start a second app, check the first one for errors, migrate it, and ship both to users on different mobile platforms. He wonders whether one assistant can cover all of those stages.

According to its Claude marketplace listing, the SAP MDK MCP Server plugin is meant for that range of work. The listing names four activities: "Create, validate, migrate, and deploy cross-platform mobile apps." Tomás's new app falls under creating, his error checks under validating, the move of the old app under migrating, and the release under deploying. The listing frames all four as AI-assisted development of MDK applications, and the plugin is installed through the listing's "Add to Claude" button.